**What the API does and doesn't do with `fallback_credit_token`**

`fallback_credit_token` is the value that a Claude refusal can return and a retry redeems under the fallback credit beta. No endpoint reads a token, and none revokes one. Token counting rejects a request that includes the field. For refusals outside message threads, the token is stateless, which means the API stores nothing about it. Tokens from message threads are the exception to that statelessness, and they are single-use.